With an Anthropic API key in `$ANTHROPIC_API_KEY` and a `tdst_...` ID in `$DESTINATION_ID`, one shell command permanently removes a telemetry destination and stops the Claude API from sending spans to it:

```bash
curl https://api.anthropic.com/v1/organizations/telemetry_destinations/$DESTINATION_ID \
    -X DELETE \
    -H 'anthropic-version: 2026-10-21' \
    -H "Authorization: Bearer $ANTHROPIC_API_KEY"
```

The key goes in the `Authorization` header after `Bearer`. This curl request invokes Delete a Telemetry Destination, one of the beta organization endpoints.